When a seller asks to log a call, the Common Room plugin's call-prep skill looks for a record of it in a fixed order. First comes the transcript or call analysis from `~~conversation intelligence` (Zoom, Gong), if that is connected. Second is call recording activity in Common Room, and third is the seller's notes. If none of these exists, Claude asks for notes. The skill states: "Never infer what happened from the calendar entry alone."